**The `organization_ids[]` query parameter**

`organization_ids[]` is an optional array of strings that filters the Claude API compliance endpoint `GET /v1/compliance/apps/chats` by organization. It accepts two identifier forms: an `org_...` ID or an organization UUID. The available IDs are enumerated with `GET /v1/compliance/organizations`.

```http
GET /v1/compliance/organizations
GET /v1/compliance/apps/chats?organization_ids[]={organization_id}
```